`SELF_HOSTED_AGENT_PROXY_SECRETS_FILE` gives Claude Code's self-hosted Agent Proxy the path of its secrets file and has no default. `SELF_HOSTED_AGENT_PROXY_ACCEPT_INLINE_SECRETS` governs a second origin of secrets: the secrets and tokens that Anthropic sends from credentials saved in your organization's settings on claude.ai. Its default, `true`, accepts them. With the value `false`, the proxy refuses them.

```bash
export SELF_HOSTED_AGENT_PROXY_SECRETS_FILE=/path/to/secrets-file
export SELF_HOSTED_AGENT_PROXY_ACCEPT_INLINE_SECRETS=false
```